**Out of memory** and `failed: oom` are failures that Claude Science code can hit while running in the virtual machine on your own computer. The fix for either message has two steps: raise the memory limit, and then ask Claude to try again. Claude Science is in beta and needs a paid Claude plan.